`log.Fatal("turn still paused after 5 resumes")` is how Anthropic's sample manual tool loop for the Claude Go SDK gives up on a turn that keeps returning `pause_turn`, the stop reason for a server-side tool at its iteration limit. Each paused response increments a counter, and the program exits once the count exceeds 5.

```go
if resp.StopReason == anthropic.StopReasonPauseTurn {
    pauses++
    if pauses > 5 {
        log.Fatal("turn still paused after 5 resumes")
    }
    continue
}
pauses = 0
```

Because the last line clears the count after any unpaused response, only an unbroken run of pauses triggers the exit.